`future.exception()` decides the shape of a slow call's final result in Anthropic's Python loop for async tools on the Claude Messages API. If it returns `None`, the `tool_result` reuses the call's `tool_use_id`, carries the output and omits `status`. Otherwise the result is marked failed.

```python
package = packages.pop(tool_use_id)
error = future.exception()
if error is None:
    results.append({"type": "tool_result", "tool_use_id": tool_use_id, "content": future.result()})
else:
    results.append({"type": "tool_result", "tool_use_id": tool_use_id, "content": f"{package}: {type(error).__name__}: {error}", "status": "failed"})
```

`packages` is a second dict, keyed by `tool_use` id, that remembers what each running call is working on, so failed or stopped results can name it.